`"project"` is a value of the Claude Agent SDK's setting sources option (`setting_sources` in Python, `settingSources` in TypeScript). It loads three groups of files, each with its own search range, where `<cwd>` is the working directory. Project `settings.json` and hooks come from `<cwd>/.claude/`. CLAUDE.md and `.claude/rules/*.md` come from `<cwd>` and its parent directories. Skills, commands, and subagents come from `<cwd>` and every parent directory up to the repository root.

```python
from claude_agent_sdk import ClaudeAgentOptions

options = ClaudeAgentOptions(setting_sources=["project"])
```